`violations` is the top-level key of the JSON object requested from Claude in batch content moderation, where one Claude API prompt contains many user messages. The prompt says to respond with ONLY a JSON object in this format:

```
{
  "violations": [
    {
      "id": <message id>,
      "categories": [list of violated categories],
      "explanation": <Explanation of why there's a violation>
    }
  ]
}
```

The array lists all messages that contain violations. Each entry gives the message's ID, the unsafe categories it violates, and the reason.